**`base_model` and `cad_backend` both null**

`base_model` and `cad_backend` are optional header fields in the variant manifest of the claude-for-manufacturing plugin. The first identifies the base CAD model and the second names the CAD backend. According to the variant manifest contract, a manifest in which both are null is a valid hand-authored manifest. The `trade-study-report` skill degrades silently in that case, and no comment is needed in its report.